The errored-scan reason `scan_invalid_archive` appears in the Claude Plugins API when a content scan refused or could not process a plugin version's archive. Running the scan again does not help, so the remedy is changed files stored as a new version. Known causes include very repetitive content and pairs of file paths that differ only in letter case, Unicode normalization, or trailing dots and spaces. For a path pair, rename one file. Plugins synchronized from Git can run into this, as with `Read.md` beside `read.md`. Under the `ce-plugins-2026-09-01` beta, the value is written with hyphens instead of underscores.